The security model for MCP tunnels in Claude Enterprise has two parts: what a tunnel protects, and what remains. The second part exists because a tunnel does not cover everything by itself. Network choices matter too. For example, a forward proxy that intercepts TLS and inspects all of the tunnel stack's connections can read both the connect token and the setup token, and it can send its own requests to your MCP servers.